**The `prompt.context` event**

`prompt.context` is an event in Claude Code's hooks system. It gives a hook the instruction files behind `claudeMd`, in load order, each in this shape:

```
{ path, kind, content, parent? }
```

The kinds are `managed`, `user`, `project`, `local` and `memory`. A hook responds with the list changed. After that the engine renders `claudeMd` from the answered files, using its own preamble and framing, and announces the files by name. A plugin such as agents-md edits the list but does not render it.